**Q: A contributor says they've dealt with all my feedback on their pull request, and I'd like to know whether that's so before I review it again. Does the DataHub Skills plugin have anything for this?**

It does. The DataHub Skills plugin in the Claude marketplace includes an agent called `comment-resolution-checker`. Its listing says to use it when you need to verify whether a PR author has genuinely addressed previous review comments before re-review. To do that, the agent fetches the review comments and classifies them by type. It is one of four agents in the plugin, alongside `connector-researcher`, `connector-validator` and `metadata-searcher`.